**Following a Claude plugin through review**

After submitting a plugin to the Claude directory, a developer may want to know what stage the review has reached, what the safety scan found, and which changes are recommended. All three are visible in the same tool that took the submission. That tool is Anthropic's directory submission portal, whose review status and feedback feature was described on September 25, 2026.